**Q: What does "dependency" mean for a Claude Code plugin? Is it like an npm package?**

Not quite. In Claude Code, a plugin dependency is another *plugin* that yours relies on, for example one that provides an MCP server or a skill your plugin calls. The npm and Bun packages that your plugin's own code needs are a separate matter and are declared differently.

For each plugin dependency, you can optionally declare a version constraint. That is a semantic-version range, such as `^2.0` or `~2.1.0`, describing the releases you have tested your plugin against. So if your `deploy-kit` plugin calls a tool from a `secrets-vault` plugin, `secrets-vault` is the dependency, and `~2.1.0` could be its constraint.